**Keeping an agent responsive during a long MCP call**

Some calls to an MCP server take a long time. Claude Managed Agents lets the server move such a call into the background, with a limit of 24 hours, so that the agent continues its work and still answers the messages that a user sends. A call handled this way is called an MCP Task, and the feature has been in beta since December 9, 2026.